Monday morning at a pest-control scheduling service starts with a stalled agent. The agent that reshuffles technician routes was paused over the weekend, and the dispatcher who relies on it has clicked around the console for ten minutes trying to get it going. The company runs Claude Managed Agents on its own self-hosted server, with risk detection, the feature that reviews agent sessions and flags risky ones.

The dispatcher cannot undo this pause herself. When risk detection or an administrator has paused an agent, only an administrator can resume it, so her step is to ask one. The administrator should also know that a resumed agent that still meets the automatic pause rule can be paused again by the next check.